A recipe app reads handwritten cards with Claude and retries refused uploads by parsing the suggested width and height from the error text. One day the parser crashes because the message holds no suggested size. The app's image blocks set `"transformations": { "oversized_image": "error" }`, which asks the Messages API to reject a picture instead of shrinking it.

A second kind of rejection exists for marked images. If the API cannot determine such an image's dimensions, it refuses the image rather than passing it through. The error then says that the source dimensions could not be determined, in place of the usual resize message. This fits the setting's guarantee that no image set to `"error"` reaches the model resized. The developer should give this case its own branch instead of expecting a resize target in every rejection.